An e-commerce company's search assistant already writes to a shared Amazon S3 bucket. A developer points a second workspace, for a returns chatbot, at the same bucket. Fresh files show up within seconds, and he nearly calls the job done.

Those files prove nothing about the second workspace. Customer-owned storage, part of Enterprise Frontier Safeguards (EFS, in beta), keeps Sealed Safety Data in your bucket, and a change is normally confirmed by new objects under `slab/` or `safeguards-data/slab/`. When another workspace already sends data to that bucket, new objects don't show that this change took effect. He should ask the Anthropic account team before sending real traffic.

The account team also handles the opposite symptom. If no new objects have appeared under `slab/` or `safeguards-data/slab/` 4 hours after you make the change, contact them. An empty prefix shortly after the change is expected, even when setup succeeded.